**Q: I'd like a copyright sign in a Word document that I'm generating from JavaScript. Does the `docx` library have something for special characters?**

It has `SymbolRun`, which inserts a symbol from a character code and a font. The docx-js.md tutorial in the docx skill of Anthropic's Resume Generator demo gives two examples:

```javascript
new SymbolRun({ char: "2022", font: "Symbol" }), // Bullet •
new SymbolRun({ char: "00A9", font: "Arial" })   // Copyright ©
```

The code `"00A9"` with the Arial font produces the copyright sign (©), and `"2022"` with the Symbol font produces a bullet (•). In the tutorial, `SymbolRun` is imported with `require('docx')` and sits in a `Paragraph`'s `children` array next to `TextRun` objects. For bulleted lists, the same tutorial says to use the numbering config rather than unicode bullet symbols.